Two callable functions are finished for a Java event-catering planner, one for the forecast and one for adding guest counts. What is missing is the part that sends the question, runs whatever Claude asks for and returns the results.

`BetaToolRunner`, the beta tool runner in the Claude Java SDK, manages that request/response cycle. It is built from the beta `MessageCreateParams` class in `com.anthropic.models.beta.messages`, with one `addTool` call per `BetaRunnableTool`. This example uses `claude-opus-5-6`.

```java
import com.anthropic.models.beta.messages.MessageCreateParams;

BetaToolRunner runner = client.beta()
    .messages()
    .toolRunner(MessageCreateParams.builder()
        .model(Model.CLAUDE_OPUS_5_6)
        .maxTokens(1024)
        .addUserMessage("What's the weather like in Paris? Also, what's 15 + 27?")
        .addTool(getWeather)
        .addTool(calculateSum)
        .build());

for (BetaMessage message : runner) {
    IO.println(message);
}
```

The `for` loop receives each `BetaMessage` from Claude. It continues until Claude returns a message without a tool use, or until `.maxIterations()` is reached if that limit was set.